Rafael administers Claude for a logistics company on the Enterprise plan. His engineers built a custom connector that serves instruction packs to Claude Code, and he has been reading each revision by hand. He wants to know whether any automatic check runs too.

Anthropic scans MCP skills (skills delivered by a Model Context Protocol server) from custom connectors while the Enterprise organization keeps security scanning on. Rafael finds the switch in the **Policy** tab or page of **Organization settings**, named either **Plugin security scanning** or **Skill and plugin security scanning**. With it on, a skill version loads only after its scan finishes, and a failing version is blocked. With it off, those skills aren't scanned.

An exception applies to some organizations, including those with zero data retention or customer-managed encryption keys: connector skills there load unscanned after an Owner turns on **Skills over MCP**.